To let a greenhouse-control agent call a seed supplier's API from its sandbox, a horticulture developer switched on outbound proxying and asked what else had to be filled in.

Once `egress.gateway_enabled` is `true`, a self-hosted Claude Managed Agents server works with the egress gateway, which carries sandbox traffic to public hosts. Three more settings are then required, and none has a default:

- `egress.gateway_proxy_address`: the `host:port` at which sandboxes reach the gateway's proxy port.
- `egress.ca_cert_file`: the path of the PEM certificate of the gateway's certificate authority.
- `egress.gateway_key_file`: the path of a file holding the key that the gateway presents to the server.

A fourth setting, `egress.gateway_listen`, can be left alone. It is the address of the server's second listener, which serves only the gateway. Its default, `:8410`, listens on every interface. The server doesn't start if any of these is set while the gateway is disabled.